**`json` and `AnyUrl` imports for `read_resource`**

`json` and `AnyUrl` are required imports for implementing `read_resource`, the function that fetches a resource by URI, in a Python Model Context Protocol (MCP) client. The `json` module parses JSON responses from the MCP server. `AnyUrl`, imported from `pydantic`, ensures proper type handling for the URI parameter that identifies the resource.

```python
import json
from pydantic import AnyUrl
```